**Thinking summaries, streamed: what a Claude API application displays**

Thinking summaries are condensed accounts of Claude's thinking, the reasoning that leads to an answer. A Claude API application that uses thinking can stream them, which means that it displays the summary as it arrives instead of waiting for the complete response. The display follows a fixed order: the summary of the thinking appears first, and the answer appears after it. Anthropic's thinking examples for Claude Platform include one titled "Streaming thinking summaries" that demonstrates this technique.